**"No silent supplement" in feature-risk-assessment**

"No silent supplement" is a rule in the feature-risk-assessment skill, part of the product-legal plugin in Anthropic's claude-for-legal repository. It applies when a query to the configured legal research tool returns few or no results for the regime or precedent that the assessment needs. Claude is told to report what was found and stop. It is also told not to fill the gap from web search or model knowledge without asking. The skill closes the rule with this line: "A lawyer decides whether to accept lower-confidence sources."